Swapping a retiring model out of an agent leaves that agent's cron runs on the old configuration. A scheduled deployment in Claude Managed Agents (beta) is tied to a single version of its agent, and later edits to the agent don't reach it. To pick up the newest version, update the deployment and resend the unchanged agent ID; a paused deployment then also needs an unpause. The ID goes in the `agent` field, which the C# and Go SDKs call `Agent`.